"OK", "Click Here" and "Button" are vague labels, and builders of Zoom Team Chat chatbot cards are advised not to put them on buttons. The preferred wording names the action clearly, in the manner of "Approve Request", "Cancel Order" or "View Details". This recommendation for clear, action-oriented labels appears under button design in the message card reference of the Zoom plugin, the partner-built Claude plugin in the anthropics/knowledge-work-plugins repository.